**Why test transcripts are still saved to disk**

Both the hill-climbing report and the closing before/after comparisons draw on transcripts of held-out test cases, so an eval runner for a Claude-powered app writes a trace for every case, test included. Leakage is prevented at another point. When failures are analyzed to propose the next change, only files from the train split are handed over. In the `/claude-api hillclimb` workflow, that restriction in the Analyze step is how the train/test wall is kept.